**My first Terraform config creates an Anthropic workspace and a federation rule for it. Is the rule all the second config needs to authenticate?**

One piece is missing. When you split the beta `anthropics/anthropic` provider's work into a configuration that creates the workspace and another that manages Managed Agents resources, a federation rule created by the first for that workspace is a valid credential source. The first configuration must then also add the rule's service account to the workspace, using `anthropic_workspace_service_account`.

The alternative is an `ant` CLI login under a new profile name:

```sh
ant auth login --profile <new name> --workspace-id <id>
```

Whichever you pick, set `workspace_id` in the second provider block, so the provider stops if the credential acts elsewhere.